Asking "Review the error handling in the API client" brings in `silent-failure-hunter`. Asking "I've added documentation - is it accurate?" brings in `comment-analyzer`, and "Can you check if the tests cover all edge cases?" brings in `pr-test-analyzer`. In each case the request matches one agent's focus area, and Claude picks the fitting agent automatically. This is how individual agent usage works once Anthropic's PR Review Toolkit plugin is installed, as described by that plugin's README.